**Forced replacement of `anthropic_service_account` fails while creating the new account. `create_before_destroy` is set. Fix?**

Change `name` in the same apply that replaces the old account. With `create_before_destroy`, Terraform creates the new service account before it archives the old one, so both would briefly be unarchived. Two service accounts that aren't archived can't share a name, and the creation fails.

```hcl
resource "anthropic_service_account" "ci" {
  name = "ci-runner-2" # the old account is "ci-runner"
  # other arguments unchanged

  lifecycle {
    create_before_destroy = true
  }
}
```

The Anthropic Terraform provider also gives this resource a `deletion_protection` argument, which defaults to `true` and makes a forced replacement fail at apply time. Turn it off in an earlier apply.